**Our agent permissions are locked down tight, so I figure logging is mostly a nice-to-have. Am I wrong?**

You are. Anthropic's guide "Zero Trust for AI agents" assigns the two different jobs: access controls prevent unauthorized actions, and observability reveals what actually happened. An organization that lacks comprehensive logging and audit trails has no way to verify that its access controls worked as intended. It also cannot investigate incidents or demonstrate compliance. The guide sets the bar higher than a list of actions, too. Effective observability, in its account, records what agents did together with why they did it and who authorized it.